A medical writer at a small device company has the first seven sections of a study protocol drafted and wants to know how much text is planned for oversight visits, quality and records. She is using the clinical-trial-protocol skill from Anthropic's anthropics/life-sciences GitHub repository, which generates protocols for medical devices or drugs in Claude Code.

The answer sits in the skill's Step 4 reference file, `04-protocol-operations.md`. It tells Claude to draft Section 10.7 Clinical Monitoring at about 40 lines, Section 10.8 Quality Assurance and Quality Control at about 40 lines, and Section 10.9 Data Handling and Record Keeping at about 60 lines. All three belong to Section 10, Supporting Documentation and Operational Considerations. Step 4 requires Step 3 to be completed first.

The skill is installed with these commands:

```bash
/plugin marketplace add anthropics/life-sciences
/plugin install clinical-trial-protocol@life-sciences
```